**Our Cowork spend and message counts keep falling every week, yet nobody says they've stopped using it. Is adoption collapsing?**

Check whether those members have moved to the unified Claude experience, which brings Chat and Cowork together on Enterprise plans. For those people, both the claude.ai admin dashboard and the Analytics API (Enterprise only) report chat and Cowork usage under "Chat and Cowork unified" instead of under Chat or Cowork. If your totals read only the Cowork line, the numbers will seem to drop as members move over. Include "Chat and Cowork unified" whenever you add up Claude Cowork spend, tokens, or messages. Headcount is handled differently: use the overall active users figure to count people.